Each time Priyesh restores his credential helper in the service account's git settings, it vanishes when the next Claude session begins. He administers runners for a Claude Code self-hosted environment (public beta on Team and Enterprise plans) and is moving them off the Anthropic git proxy, the mode in which Anthropic serves git for sessions.

A runner started with `--use-anthropic-git-proxy` rewrites the global git config before each session, so edits made while it runs are lost. To keep credentials in that config after turning the proxy off, he follows this order:

1. Stop the runners first.
2. Delete `$XDG_CONFIG_HOME/git`, which is `~/.config/git` by default.
3. Replace `~/.gitconfig`, or the file that `GIT_CONFIG_GLOBAL` names, with his own.

He then restarts the runners without the flag or `CLAUDE_RUNNER_USE_GIT_PROXY`, so that they register without the git proxy.